**How to decide when a Managed Agents turn, thread or session is over (Python)**

A client that answers tool calls for Claude Managed Agents must know when to stop waiting. Anthropic's reference custom tool loop (Python 3.11+, `anthropic` 2.19.0+) reads status events at three levels. In this excerpt, `calls` maps tool-use event IDs to events and `done` signals the end of the turn.

```python
match event.type:
    case "session.thread_status_idle":
        if event.stop_reason.type != "requires_action":
            drop_thread(event.session_thread_id)
    case "session.thread_status_terminated":
        drop_thread(event.session_thread_id)
    case "session.status_idle":
        done = event.stop_reason.type != "requires_action"
        if done:
            calls.clear()
    case "session.status_running" | "user.message" | "user.define_outcome":
        done = False
    case "session.status_terminated" | "session.deleted":
        calls.clear()


def drop_thread(thread_id: str) -> None:
    for call in list(calls.values()):
        if call.session_thread_id == thread_id:
            del calls[call.id]
```

**Step 1: handle threads.** A subagent's call may be closed by the server with only a thread status visible on the session stream. Forget a thread's calls when it terminates, or when it idles for a reason other than `requires_action`. A thread idling with `requires_action` keeps its calls.

**Step 2: handle turns.** Apply the same stop-reason test to `session.status_idle`. Once the turn is finished, empty `calls`. A running status, a user message or a defined outcome turns `done` off again.

**Step 3: handle the session.** Termination and deletion events empty `calls` but, as the code shows, do not set `done`. Exit on termination comes from a check at each connection, made just after the stream opens: if `sessions.retrieve(session.id)` reports status `"terminated"`, the loop breaks. Here `sessions` is `AsyncAnthropic(max_retries=10).beta.sessions`.

**Step 4: recompute after reconnecting.** For a session that is not terminated, clear all local tracking, set `done` to false, and pass the whole history from `sessions.events.list(session.id)` through the same handlers.